Creating GEO prompts, scans and sequences, approving a GEO content brief, and deleting GEO prompts, sequences or competitors are each covered by a named tool in one Claude Marketplace plugin. The tool names are `create_geo_prompt`, `create_geo_scan`, `create_geo_sequence`, `approve_geo_content_brief`, `delete_geo_prompt`, `delete_geo_sequence` and `delete_geo_competitor`. They belong to Notra, the plugin whose tagline is "Track AI search visibility".